Rapid iteration, live debugging, and interactive agents whose user experience improves with output speed are the cases Anthropic has in mind for a speed-first mode on Claude Opus 5.5. Anthropic puts the gain at up to 2.5x faster generation of output tokens, a figure stated as an upper bound. Generally available to customers of Claude Models on Google Cloud (Anthropic managed), the feature is called Fast Mode.